Applicants to a recruiting platform submit Word résumés, and the developer planned to attach them the way he attaches PDFs. The `document` content block of the Claude Messages API doesn't support formats such as .docx and .xlsx. For those, he converts the file to plain text and puts the content directly in the message. This Python SDK example reads the converted text and sends it in a `text` block with the instruction:

```python
client = anthropic.Anthropic()

with open("document.txt") as f:
    text_content = f.read()

response = client.messages.create(
    model="claude-opus-5-6",
    max_tokens=1024,
    messages=[{"role": "user", "content": [{
        "type": "text",
        "text": f"Here's the document content:\n\n{text_content}\n\nPlease summarize this document.",
    }]}],
)
```

No file ID is involved, because the résumé's text travels in the request itself. An .xlsx spreadsheet that Claude should read as text is handled the same way.